**Unlinking and re-approval on a `billing:attribution` connection**

Unlinking and re-approval with different scopes both revoke the tokens of a `billing:attribution` connection in Claude Platform OAuth (beta), including its current access token. Unlinking counts whether the customer or the app does it. Re-approval counts when the customer approves a new authorization request with different scopes for the same user profile (the record representing that customer in the app's organization) and the app exchanges the resulting code. The new connection then replaces the earlier one.